The **LSP plugin recommendation** dialog in Claude Code, which offers to install a code intelligence plugin (a plugin that connects Claude Code to a language server), depends on a match for the file that Claude edited. A marketplace must list such a plugin for the file's extension, and the plugin's binary must be installed. The marketplace can be one you added or the official one that Claude Code registered for you. If several marketplaces have a plugin for the extension, the official marketplace's plugin is the one offered.